# How to Map Roadmap Dependencies

A dependency is something a roadmap item needs before it can start or finish. The `roadmap-update` skill in Anthropic's Product Management plugin (repository anthropics/knowledge-work-plugins) covers identifying, managing and reducing them.

**Step 1: Search five categories.**
- Technical dependencies arise when one feature requires infrastructure work from another.
- Team dependencies arise when another team, such as design, platform or data, has to contribute work.
- External dependencies mean waiting on a vendor, partner or third-party integration.
- Knowledge dependencies mean that research or investigation results are needed before starting.
- Sequential dependencies mean that Feature A must ship before Feature B starts, because of shared code or user flow.

**Step 2: Manage what you found.** Write every dependency into the roadmap explicitly. Give each one an owner who is responsible for resolving it and a "need by" date, which marks when the depending item needs it resolved. Build buffer around these items, since the skill calls dependencies the highest-risk items on any roadmap. Raise the ones that cross team boundaries early, because they require coordination, and decide in a contingency plan what you will do if one slips.

**Step 3: Try to shrink the list.** The skill poses four questions. Could a simpler version avoid the dependency? Could an interface contract or a mock let the work run in parallel? Could a different sequence move the dependency earlier? Could your own team absorb the work and so remove the cross-team coordination?